"Does each of us have to apply separately?" a postdoc asks at a chemistry group meeting, where eight people want the same AI assistant. Under Anthropic's Claude Team plan for scientists, the route runs through the principal investigator (PI), the person who leads the group.

The PI gets verified, which qualifies them for a Claude Team subscription plan. The PI then adds the research team to seats of two kinds. Standard seats are free, and Premium seats cost $15 per month. Anthropic says 10,000 scientists around the world can now get Claude at no cost to start this way. Availability is limited, so the group's final pricing is confirmed only after verification at sign-up. Once the approval email arrives, the PI can add seats right away.